**My language has no official LSP plugin for Claude Code. Am I stuck?**

*I thought Claude Code only supported the language servers in Anthropic's official marketplace. Mine isn't there.*

You can still connect it by writing a plugin of your own. A code intelligence plugin tells Claude Code how to reach a language server, and building one takes two steps:

1. Create a plugin containing an `.lsp.json` file that names the command that runs the server and the file extensions it handles.
2. Load the plugin with `--plugin-dir`, or publish it to a marketplace.

With the server running, Claude gets diagnostics after edits and code navigation for those files. That holds in terminal sessions; Claude Code doesn't start plugin language servers in cloud sessions.